To check what is stored for one registered end customer on the Claude platform, a caller puts the profile's ID in the path of Get User Profile:

```
GET /v1/user_profiles/{user_profile_id}
```

When the goal is instead to see the user profiles in an organization, newest first by default, the User Profiles API offers List User Profiles, which uses the same path without an ID:

```
GET /v1/user_profiles
```